An applicant on Claude Platform on AWS who wants Enterprise Frontier Safeguards (EFS, in beta) has two roles to arrange. One concerns Claude organizations that the company has linked in Anthropic's Verification Portal: the applicant must be Organization Admin in all of them. The other is picked at the moment of signing in to the Claude Console from the AWS Console, and the role to pick there is Admin.